**A SIEM that silently stops receiving Claude for Government events**

After an agency leaves Claude for Government Web, its SIEM or log tool can miss new events without reporting any error. This happens when the tool is left pointing at the web app's old address. Fixing it takes a new address and a new key, since the web app's keys don't transfer, and the integration has to account for event types and request parameters that differ from the web app's. The new key is a Compliance API key, created in the Claude for Government admin portal.